A certificate authority (CA) may already be on your Claude Enterprise MCP tunnel even though the Helm install stopped at a hook error. Recovery therefore involves correcting and retrying, with no manual deletion: fix what `kubectl -n mcp-tunnel logs job/mcp-tunnel-setup` reports, and run setup again, following its guidance on when `helm uninstall` applies. The object that can hold the CA is the `mcp-tunnel` Secret (named after your install), so don't delete it or its namespace.